`read:academy` is the scope that an Enterprise Admin API key carries to read Claude Academy enrollments. On December 21, 2026, the Admin API gained an endpoint that lets Claude Enterprise organizations see which members took which Claude Academy courses and who completed them. The endpoint takes an Enterprise Admin API key with that scope. One group is excluded: organizations with HIPAA readiness enabled can't use the endpoint.